**Which fields identify the same organization and control across a Security posture response and an Activity Feed record?**

Use these pairs when joining the two Compliance API sources:

| Security posture response | Activity |
| --- | --- |
| `organization_id` | `organization_uuid` |
| `controls[].id` | `control` |

The organization pair is easy to get wrong because the activity also carries a field named `organization_id`. That one has the `org_` prefix and is not the value to join on.

Control identifiers are the same on both sides, with a single exception. A stored attestation activity that names `mdm_cowork_required_organization` is counted as an activity for `mdm_chat_required_organization`, so map it to that control before you group and compare.